**`thinking.display`: two ways to get summaries from Claude Opus 5.6**

`display` belongs to the `thinking` object of a Messages API request and makes Claude Opus 5.6 fill its `thinking` blocks, which are otherwise empty, with summaries. Two values do this. With `"summarized"`, the blocks carry summaries of the reasoning and of the progress updates (longer text written between tool calls), mixed together. With `"updates"`, which is in beta and needs the `thinking-display-updates-2026-08-18` beta header, only progress updates are summarized and the reasoning stays hidden.

```python
thinking = {
    "type": "adaptive",
    "display": "summarized",
}
```